Two vault credential operations are rejected from a `limited` cloud sandbox in Claude Managed Agents (beta) even before December 14, 2026. The first is a create or update request that carries a `refresh` block (`Refresh` in C# and Go), which gets 403 no matter which organization owns the key. The second is a validation request, which gets 400 under the session's organization's key and either 400 or 403 under another organization's key. In both cases the credential type concerned is `mcp_oauth`.